**To filter out repeated Claude Managed Agents webhooks, I planned to key on `webhook-timestamp`. Will that catch retries?**

That header is the wrong key, because it is the clock for the individual delivery attempt. Deduplicate on the top-level `id` in the payload instead. It is assigned per event and not per delivery, so when Anthropic retries, every attempt carries the same `id` unchanged. Record each one that you handle, and acknowledge repeats with a 2xx without redoing the work. In a Python Flask route, where `event` comes from the SDK's `client.beta.webhooks.unwrap()` and `seen_event_ids` is your own store:

```python
if event.id in seen_event_ids:
    return "", 204
seen_event_ids.add(event.id)
```